The Jitter connector, which links Claude to the Jitter motion design platform, includes seven tools whose names refer to files, folders and workspaces. For files there are `create_file` and `list_files`. For folders there are `create_folder`, `rename_folder`, `delete_folder` and `list_folders`. For workspaces there is `list_workspaces`. All seven appear in the tool list on the connector's Claude marketplace page.